`httpx2.alias_httpx()` redirects `import httpx` to the `httpx2` fork for a whole process, and it is the alternative to editing imports module by module when upgrading to `anthropic` Python SDK 1.x. It is the better option for an application in two situations. In the first, clients, transports or exception types are shared between the SDK and other `httpx` code. In the second, the application depends on tools that patch `httpx` itself, such as tracing or APM instrumentation and HTTP mocking.